Halfway through a click on a hotel's partner portal, your executor times out. By then the site had already spawned a second page and begun sending a rate sheet. Where do those two side effects go?

They can't go on the failed result. In the browser use tool (`browser_toolset_20260801`), a `tool_result` with `is_error: true` holds error text and carries neither a `browser_state` block (the tab inventory) nor its `state_changes` list. Hold both pieces of news for the next successful result, where they are handled differently:

- The extra tab gets no `tab_opened` entry at all. It simply shows up in that result's full `tabs` inventory.
- The download event, here `download_started` with its `download_id` and `url`, is reported in that result's `state_changes`.

The error result itself echoes `"toolset_name": "browser"` and states specifically what went wrong.